`system` holds the large shared prompt in Anthropic's cURL example of Claude prompt caching. The field is written as an array with a single text block, and that block carries `cache_control`, the caching marker. The user turn in `messages` has no `cache_control` at all.

```json
{
  "model": "claude-opus-5-6",
  "max_tokens": 16000,
  "system": [
    {"type": "text", "text": "<large shared prompt...>", "cache_control": {"type": "ephemeral"}}
  ],
  "messages": [{"role": "user", "content": "Summarize the key points"}]
}
```